A student teacher placed in a third-grade room keeps opening science lessons by telling children the answer, and wonders what to do in the first minutes instead. The grades 3–5 science structure of Anthropic's `k12-lesson-plan-creation` skill answers with a phase called Launch Phenomenon, lasting 5–10 minutes. The teacher presents a specific, puzzling event that students can observe and does not reveal the explanation. The prompts are: "What do you notice? What do you wonder? What questions do we need to answer to explain this?" The teacher posts the driving question and ties the event explicitly to earlier lessons with a line such as "Last time we figured out ___. Does that help us here?" The explanation is held back because the next phase, the Investigation, is where students gather the evidence for it.